Seven different situations change how Anthropic's ESP32 desk pet looks: no bridge connection, a connection with nothing urgent, sessions actively running, an approval pending, a level up, a shake of the device, and an approval given in under 5 seconds. In that order, the states that match them are named `sleep`, `idle`, `busy`, `attention`, `celebrate`, `dizzy` and `heart`, and every one comes with a separate animation. The pet is the example device in the GitHub repository anthropics/claude-desktop-buddy.